No outbound package leaves without an `approved` state, and that gate is the first thing checked when a supplier-caused flag arrives from `root-cause-capa` in the claude-for-manufacturing plugin. Second comes verifying the part revision against the ERP item master, with any mismatch causing a hard stop. Third, single-source risk is flagged, and fourth, requalification lead time is noted. These ordered actions close Chain 5, which runs from a supplier-caused escape to an alternate source, and the skill that carries them out is `supplier-quote-request`.